**Q: I've shipped a few agent products, and I always find the daily production grind teaches the team more than the prototype did. Has Zingage said anything about what running Claude has taught them?**

It has, in general terms. Victor Hunt, CEO of Zingage, the AI agent platform that automates back-office operations for home care agencies, said in Anthropic's case study: "Running Claude in production at scale every day has sharpened our own thinking about what good agentic AI looks like." He added that the effect builds: "That compounds over time in ways that are hard to overstate."

Agentic AI here means agents that take real actions, such as updating medical records and committing caregivers to shifts. Hunt also described one specific lesson: with strong underlying reasoning, the instructions become the weakest link, which pushed Zingage to document workflows and edge cases more rigorously.